**Reading `credential: validation status` after setup**

A status of `invalid` on the `credential: validation status` line means a Sentry organization is refusing the OAuth token bound to the approving user, the SSO/custom-scheme limitation documented in Anthropic's Sentry triage quickstart. That line appears once `oauth_setup.py` has taken the user through a browser consent. Earlier in the same run, `sentry-config.json` is written and `ant apply` records a new agent, environment and vault in `claude-lock.json`. All of these steps come from one script, executed once `uv sync` has finished:

```bash
./agents/setup.sh --org <organization-slug> --project <project-slug>
```